Right after linking Slack to his Claude organization, a founder asked Claude in a channel to pull a file from the company's drive. It couldn't, even though he can open that drive himself and he was the one who redeemed the code.

Pairing grants Claude Tag (Team and Enterprise plans) no one's existing access. It takes nothing from the Slack admin who installs the app, the Owner who redeems the code, or any workspace member's connected tools. It creates a new Slack participant tied to the Claude organization, with no access to external systems.

Access arrives through connections, which are Claude Tag's own sign-ins to tools. An Owner adds them after launch, and on Enterprise a Claude Tag admin or a channel manager can too. A member's personal connectors are separate and can serve that member's own requests once the member allows it.